Ingrid, a cloud architect, is moving her company's load balancers to serve both address families. She notices that the one in front of the Claude apps gateway handles only the older kind and asks whether she can change it.

She should leave it alone. The gateway's AWS Terraform module, in `examples/gateway/aws/terraform` of anthropics/claude-code, makes its Application Load Balancer (ALB) internal and deliberately sets:

```hcl
ip_address_type = "ipv4"
```

The reason lies in developer sign-in. A dual-stack internal ALB, one serving both IPv4 and IPv6, publishes AAAA records (IPv6 DNS entries) in the public address range. The Claude Code CLI's `/login` command runs a private-network check, and that check rejects those records. An IPv4-only internal ALB avoids publishing them.